**Zoom Scribe sync transcription: which URL, which method, which auth header?**

Going by the Fast Mode Node Example in the Zoom plugin's scribe skill (part of Anthropic's knowledge-work-plugins repository), you send a POST to `https://api.zoom.us/v2/aiservices/scribe/transcribe`. Authentication is a JSON Web Token (JWT) placed in the header as `Authorization: Bearer <token>`. The example uses that same endpoint and header whether it forwards an uploaded file or submits a media URL. In the upload case, where `form` is the multipart `FormData` and `token` is the signed JWT, the call is:

```js
response = await fetch('https://api.zoom.us/v2/aiservices/scribe/transcribe', {
  method: 'POST',
  headers: { Authorization: `Bearer ${token}` },
  body: form,
});
```